**Deciding whether to keep history in a Claude Code session**

A Claude Code session that has wandered through three unrelated problems pays for all three on each new message, because earlier messages go out again every turn. Before sending a prompt, ask whether it would stand on its own in a fresh session. When it would, the history is not needed, and `/clear` removes it for good while `CLAUDE.md` and project files stay. When the prompt continues a long task, `/compact` is the right command, since it keeps a summary.